"Scheduled tasks: hand Claude the work you repeat every week", the Anthropic and Andela webinar dated Dec 22, 2026, includes a topic called "What's worth scheduling". Under it, the session offers four quick questions. They are meant to tell a user which work to hand off to a scheduled task, where Claude runs it on a schedule, and which work to keep in a chat with Claude.